A junior associate at a Tokyo law firm had been using Claude to tidy up memos and wondered whether there was an add-on built for Japanese law in particular. Browsing the Claude marketplace, she found Legal Brain Agent, listed in Japanese as 「LegalBrain エージェント」. Its page sits at claude.com/marketplace/plugins/legal-brain-agent and has an "Add to Claude" button.

The listing describes it as a legal-specialized AI agent built on one of Japan's largest legal databases; the Japanese tagline reads 「日本最大級の法律データベースを基盤にした、法務特化AIエージェント」. That size claim is the listing's own description. Before she could try the plugin on a real matter, she noted one condition on the same page: using Legal Brain Agent requires a paid contract for the service.